`incident-investigate`, the investigation skill in the claude-tag-oncall plugin for @Claude in Slack, should be used on real incidents and alerts with a person working alongside, according to the plugin's README. The advice is to use it in incident channels first, and in the monitoring channel by replying under whatever raised the matter, whether an alert bot's post or a person's own report. That person runs the query or link each finding includes, compares it against what they would have checked, and lets the skill carry out the fixes they confirm.